**`CLAUDE_CODE_FORCE_SYNC_OUTPUT`**

`CLAUDE_CODE_FORCE_SYNC_OUTPUT=1` force-enables synchronized output, the terminal feature known as DEC private mode 2026, when the terminal supports it but Claude Code does not auto-detect it. It helps with emulators such as Emacs `eat`, which implement BSU/ESU but do not reply to the capability probe. The variable has no effect under tmux. It leaves the renderer unchanged, unlike `CLAUDE_CODE_NO_FLICKER`, which switches to fullscreen rendering.

```bash
export CLAUDE_CODE_FORCE_SYNC_OUTPUT=1
claude
```